**Pacing a Compliance API job from its own responses**

A batch job can pace itself by checking, after each call, how many requests are left and when the allowance refills. The Claude Compliance API supplies this as soon as a key authenticates. The count left in the window is `anthropic-ratelimit-requests-remaining`, the RFC 3339 time of the full refill is `anthropic-ratelimit-requests-reset`, and the per-minute total is `anthropic-ratelimit-requests-limit`. Take care when mixing endpoints: numbers from Security posture, or from the remote (cloud) session list with `order_by=updated_at`, can reflect that request's separate limit instead of the shared budget.